`encrypted_stdout` is the field that replaces `stdout` in one kind of code execution output from the Claude API. It belongs to `encrypted_code_execution_result`, a result that can be found inside a `code_execution_tool_result` block. That block is possible when another tool in the request lists code execution in its `allowed_callers`, as `web_search_20260209` and later do by default. Code that handles the encrypted result should look for `encrypted_stdout`, because `stdout` is not there.